Hashtag suggestions for a social-media scheduler come from `claude-sonnet-5-6`. The PHP developer noted `string[]` in a comment above the list property, then printed the generated schema and found nothing in it saying that the entries must be text.

This is how type inference works for structured outputs (JSON replies that follow a schema) in the Claude PHP SDK:

```php
use Anthropic\Lib\Concerns\StructuredOutputModelTrait;
use Anthropic\Lib\Contracts\StructuredOutputModel;

class PostIdea implements StructuredOutputModel
{
    use StructuredOutputModelTrait;

    public string $caption;

    /** @var string[] */
    public array $hashtags;
}
```

A PHP `array` property maps to `"array"`. When its elements are scalars, as with `string[]` or `int[]`, the SDK emits just:

```json
{"type":"array"}
```

No `items` schema, the part that describes each element, is added, so the schema leaves the element type open. The SDK writes `items` only for elements that are nested `StructuredOutputModel` classes. Either check scalar entries in your own code or wrap each in a small model class.